A greeting-card shop lets customers drag a "playfulness" slider before generating a birthday verse. Behind the slider, the code changes a randomness setting sent with each Claude API request. The feature ran well on Claude Haiku 4.5, but during a trial of Claude Haiku 5.5 it started producing failed requests.

The slider controls `temperature`, one of three sampling parameters along with `top_p` and `top_k`. Sampling parameters can return an error on Claude Haiku 5.5. This is a breaking change from Claude Haiku 4.5.

Requests to Claude Haiku 5.5 should omit all three:

- `temperature`
- `top_p`
- `top_k`

The developer removes these fields from the request entirely and checks that no default configuration adds one back. The slider's position can still be described in words in the prompt, as a request for a sillier or a gentler verse.